Tomás organizes an online workshop for a beekeeping association. He has a spreadsheet of sign-ups to load in one go, a handful of audience questions to prepare in advance and an outdated feedback form to fix.

All of this falls under the meeting write permissions in Zoom's classic OAuth scopes. The scopes reference bundled with the Zoom plugin for Claude associates `meeting:write` and `meeting:write:admin` with the registrant APIs: Add a meeting registrant, Delete a meeting registrant, Update registrant's status, Perform batch registration and Update registration questions. Polls are covered by Create a meeting poll, Update a meeting poll, Delete a meeting poll and Perform batch poll creation. For surveys, the lists contain Update a meeting survey and Delete a meeting survey. Tomás would use the two batch calls and the survey update, under `meeting:write` ("View and manage your meetings") if the workshop is his own.